**Q: What monthly caps can I pick when launching Claude Tag? And why is there no picker on my screen?**

The launch step of Claude Tag setup, where an Owner turns on Claude in Slack, offers `$500`, `$1,000`, `$2,500`, `$5,000`, **Unlimited**, or **Custom**. Custom accepts a US-dollar amount up to `$1,000,000`. The preselected option is `$2,500`, unless your organization already has a Claude Tag spend limit. Usage bills against the organization's balance up to the chosen amount each month.

A missing picker means your setup included the **Buy usage credits** step, which removes the spend limit choice from the launch step. Launch first, then set the limit at `claude.ai/admin-settings/usage/claude-tag`.